**Decision Guide: Direct Query or Profile in the IHME GBD Connector**

IHME GBD is a Claude connector for the Global Burden of Disease (GBD) study run by the Institute for Health Metrics and Evaluation (IHME). It offers two ways to see the data, and it sits alongside IHME's own tools.

*Is the question specific?* Ask it directly. The connector takes questions in natural language, with no command syntax to learn, and a follow-up can tighten the scope, widen it or dispute the result.

*Is a fuller picture wanted?* A ready-made profile generates a narrative overview that includes tables, charts and maps. Five exist:

- Location
- Location Comparison
- Disease
- Sub-cause Comparison
- Risk-Outcome

The connector's tool list includes five tools with profile-building names: `build_location_profile`, `build_location_children_profile`, `build_disease_profile`, `build_disease_children_profile` and `build_risk_outcome_profile`. A sixth "build" tool is `build_choropleth_map`. Also on the list are `check_profile_cache` and `define_term`.

*Does the task need a newly modeled estimate?* The connector will not produce one. It pulls its results from the GBD database and creates no new values.

*Are GBD Compare or the Results Tool already in use?* The connector is not meant to displace them. Its marketplace listing presents it as "a fast, conversational front-end for exploring GBD data" that serves as a complement to those two IHME tools.